**Q: So if I leave `allowedDomains` as an empty array in srt, the sandboxed process gets no network at all?**

Yes. Network configuration in Anthropic Sandbox Runtime (srt) follows an allow-only pattern: all network access is denied by default, and an empty `network.allowedDomains` array means no network access. Access is opened by adding domains to that array, which supports wildcards like `*.example.com`.

An entry can also carry an optional `:port` suffix that restricts it to one destination port. For instance, `api.example.com:443` covers that host on port 443 only, and `*.example.com:8443` covers matching names on port 8443 only. Entries written without a port match any port.